**Q: What permission level did someone get on a Claude Code Security scan project? And why is it blank on some events?**

Check `role` on the `claude_code_security_scan_project_member_updated` activity, which the Compliance API returns from `GET /v1/compliance/activities` when a person's access to a scan project is granted, changed or revoked. The field gives the role granted to the member, which is full, view_triage, or view. It is an optional string that may be null, and it is omitted for revocations, so an event that revokes access carries no role. The person concerned is the one in `member_id`, and the project is the one in `scan_project_id`.